**Q: I already write prompts for a living and mostly care about realistic, industry-style examples. What's in the final chapter of the Bedrock Edition of Anthropic's Prompt Engineering Interactive Tutorial?**

Chapter 9 is titled Building Complex Prompts (Industry Use Cases) and sits in the Advanced level of the course, which is in the anthropics/courses GitHub repository. It covers building complex prompts from scratch for a chatbot and complex prompts for legal services. Two further parts are marked as exercises: Complex Prompts for Financial Services and Complex Prompts for Coding. So four use cases appear, with finance and coding being the ones set for you to practice. The chapter ends with "Congratulations & Next Steps".